**Server Cards and MCP capabilities**

The initial MCP Server Card format, from SEP-2127 (Final, Extensions Track, created 2026-01-21), does not advertise Model Context Protocol (MCP) capabilities or extension support. A card is a static description of a remote server, whereas capabilities and extensions describe negotiated runtime behavior that can depend on the client, identity, configuration and deployment state. Clients still obtain them through live protocol negotiation. A future revision can add such fields once it defines how static claims relate to runtime variants.